A policy on personal AI use can fall out of date with nothing to signal that it has happened. The safeguard is to write into the policy what will cause its author to come back to it. Claude Academy's AI Fluency for Creative Work course calls these revision triggers, and its "Putting It All Together" lesson cautions that silent staleness is what follows when they are missing.